**Validate tool calls** has two dependencies in Inference hooks for Claude Enterprise. The switch sends the tool calls in each of Claude's responses to your AI security server and holds them until a verdict arrives. With **Enforce verdicts** off, it has no effect. With **Check prompts and tool calls** off, it shows as off and can't be changed. A new configuration has it on by default.